Protections that a customer set up in their own Claude organization stay behind when your app stops using their API key. Their CMEK (customer-managed encryption keys), IP allowlist, zero data retention and BAA (business associate agreement) don't extend to the new requests, since those execute in your organization under your data terms. That is how Linked billing, in beta as part of Claude Platform OAuth, treats a migrated customer's traffic.